**Q: How is the verification checklist in Pitch Agent's pitch-deck skill organized, and what does it check about formulas and inputs?**

The checklist in `calculation-standards.md` (Anthropic's anthropics/financial-services repository) is run before using any calculated value from source data. It has four parts: formula, input, output and consensus verification.

Formula checks confirm that projections use the compound annual growth rate (CAGR) formula `PV × (1 + r)^n`, and that multiples are enterprise value (EV) ÷ metric, not reversed. They also confirm that growth rates have the correct base year in the denominator and that percentage shares sum to about 100% where applicable.

Input checks confirm that base-year figures match source documents, that growth rates match the stated methodology, that the number of years (n) is counted correctly, and that currency and units are consistent ($bn vs $m).